A solo developer is pricing a subscription for a garden-planning iPhone app. The app calls Claude through Apple's Foundation Models framework, and she cannot tell who will send the bill or whether this route carries a special rate.

With Claude for Foundation Models, the beta Swift package that connects Claude to that framework on the OS 27 betas, usage is charged to her own Anthropic account. The rate is standard API pricing, so she can budget with the ordinary Claude API prices for the model she picks. One practical step follows: her organization must have either an available credit balance or an active billing method. She should check that one of the two is in place before she starts sending requests from the app.